An application that batches events might send "stop, and do this instead" as a single request to a Claude Managed Agents (beta, header `managed-agents-2026-04-01`) session with async tools. If the session is at `requires_action` at that moment, the response is a 400, because the request pairs a `user.message` event with a `user.interrupt` event. Split the batch so that the interrupt travels alone.